**Replacing a hard-coded dropdown**

Lukas maintains an internal playground whose code already works in the `client.beta` namespace of the Anthropic Python SDK. Its picker of Claude models is a hand-typed list that he has to remember to edit.

The beta namespace exposes model information through `client.beta.models`, so the picker can be filled from the API. There are two methods:

- `client.beta.models.list(**params)` sends GET /v1/models and returns `SyncPage[BetaModelInfo]`, a paginated result of model records.
- `client.beta.models.retrieve(model_id)` sends GET /v1/models/{model_id} and returns a single `BetaModelInfo`.

```python
# client is the Anthropic Python SDK client
available = client.beta.models.list()
details = client.beta.models.retrieve(model_id)
```

Lukas calls `list` to build the dropdown and `retrieve` when a user selects an entry. For his type hints, the page type of this beta method is `SyncPage`, and each item is a `BetaModelInfo`.